"Backend Automation with Server-to-Server OAuth" is a use-case guide in the general skill of the Zoom plugin, a partner-built Claude plugin kept in the GitHub repository anthropics/knowledge-work-plugins. Its file is `partner-built/zoom-plugin/skills/general/use-cases/backend-automation-s2s-oauth.md`. The guide shows how to automate operations on a Zoom account using Server-to-Server OAuth, abbreviated S2S OAuth, for machine-to-machine authentication.